**Incident review: repeated tool runs in a research assistant**

*System.* A research assistant calls `claude-sonnet-5-6` on the Claude API with server tools. It enables Resumable Messages, the beta feature (header `resumption-2026-10-08`) that continues an unfinished turn by means of a resumption token.

*What happened.* Several resuming requests failed with 5xx errors, and the client resent each one with the same token, which is the correct reaction. The team was surprised afterward that the bill covered several requests per turn and that server tools had run more than once.

*Finding 1: billing.* The cost dashboard assumed one request per turn. Under Resumable Messages a turn can consist of multiple requests, and the feature's pricing decides how they are charged. The API bills every retry that it serves.

*Finding 2: tools.* The team had applied its general tool-handling logic without review. Resumable Messages has special rules for tools, and further special rules for use through the SDK. A retry can run server tools again.

*Finding 3: tokens.* A few turns sat in a queue until their tokens expired and then failed with `resumption_token_unusable`. Tokens have a limited lifetime and a size limit, and certain stops return no token at all. The client had no path for either the expired or the missing case.

*Finding 4: one unexplained response.* A single response matched none of these causes. The step for an unexpected response is to report it to support with its request ID, and the logs had not kept that ID.

*Actions.* Track cost per turn across all of its requests. Add a start-again path that sends no token, omits the turn's blocks and clears the turn's output from the display. Log the request ID of every response.